**Reviewing changes to Claude in Slack like infrastructure changes**

Suppose a Claude Enterprise organization wants a new set of instructions for Claude in a Slack channel to get the review that its infrastructure changes already get. It can declare those settings in Terraform configuration files and let Anthropic's Terraform provider make the calls to the beta Claude Tag API. The resources that do this share a name pattern: `anthropic_beta_claude_tag_*`.